Preparing a Claude Opus 4.6 request, or one for an earlier Opus model, for `claude-fable-5-2` means deleting its sampling controls and its fixed thinking allowance. How deeply Claude Fable 5.2 thinks is governed by an effort level, so pick one to take over from the token budget. The Messages API fields to remove are `temperature`, `top_p`, `top_k`, and the manual thinking configuration:

```text
thinking: {type: "enabled", budget_tokens: N}
```